**Q: I've got the authorization code back from Zoom's OAuth flow. How do I trade it for an access token in Node?**

The example `handleOAuthCallback(code)` function in the Authorization Patterns reference of the Zoom plugin for Claude does this with an axios POST to `https://zoom.us/oauth/token`. The request body is `null`. Three params go with it: `grant_type: 'authorization_code'`, `code` and `redirect_uri`. The client ID is passed as the auth username and the client secret as the password.

```javascript
const response = await axios.post('https://zoom.us/oauth/token', null, {
  params: {
    grant_type: 'authorization_code',
    code: code,
    redirect_uri: REDIRECT_URI
  },
  auth: {
    username: CLIENT_ID,
    password: CLIENT_SECRET
  }
});
```

The response includes the `scope` value, which the example goes on to store with the token.